`/process-doc` is the slash command in Anthropic's Operations plugin (anthropics/knowledge-work-plugins) that documents a business process. It produces flowcharts, RACI matrices (tables of who is responsible, accountable, consulted and informed), SOPs (standard operating procedures) and runbooks. The plugin's README gives this example:

```
/process-doc employee offboarding
```

The user describes the process or walks through it, and gets a complete SOP with a flowchart, a RACI matrix and step-by-step procedures.